The Zoom Meeting SDK starts from Zoom's own UI and lets the developer add customization on top of it. The Zoom Video SDK works differently: there the developer builds the UI from scratch. The partner-built Zoom plugin for Claude draws this contrast in its `build-zoom-meeting-sdk-app` skill, which describes the Meeting SDK as providing "Zoom's UI with customization options" on the web.